`AnthropicSelfHostedEnvironmentAccess` contains no `Get*` or `List*` wildcard. This AWS managed policy for Claude Platform on AWS names its actions one by one: `GetEnvironment`, `ProcessEnvironmentWork`, `GetSession`, `UpdateSession`, `GetSkill` and `CallWithBearerToken`. Those six are enough to run a self-hosted sandbox worker, and the policy is the narrowest managed one sufficient for that job. Attach it to the IAM principal that the environment worker authenticates as. Like the other managed policies, it applies to `Resource: "*"`.